The MAIA connector for Claude, which gives access to the MAIA geospatial research engine for U.S. places, offers 20 tools. In alphabetical order they are:

```
add_county_of_choice
approve_step
create_project
find_county
get_import
get_project
get_run
get_upload_link
import_rows
list_projects
list_skills
maia_guide
project_schema
query_project
respond
save_skill
save_to_maia_memory
search_docs
send_message
stop_run
```

MAIA's listing in the Claude marketplace on claude.com gives these names.